A working cobrowse connection shows two signs: the agent can see the customer's browser, and each side displays the status "Connected". To reach that point, a developer plays both roles, using two separate browsers or pairing incognito mode with normal mode. Starting the session on the customer page produces a 6-digit PIN, which is then typed into the iframe on the agent page. Clicking "End Session" from either the customer or the agent side closes it. These are the testing steps for the Zoom Cobrowse SDK in the Zoom plugin's get-started guide (anthropics/knowledge-work-plugins).